Self-hosted Claude Managed Agents includes a feature called scheduled deployments, which start an agent at times you choose in advance. Whenever one of those times arrives, your own server opens a new session for the run, so no person has to launch the work. The feature suits jobs that repeat, with a nightly report as a typical case, and it spares you from maintaining a separate scheduler. Using it requires access to self-hosted Claude Managed Agents, which you request by contacting your Anthropic account team.